Dmitri runs a two-van moving company and is tired of software that asks him the same setup question every week. He wants to say once how his paperwork should be delivered and have it remembered.

Anthropic's Small Business plugin handles this during onboarding. The owner's document format preference, meaning the form in which proposals, job posts and similar documents arrive, is set once while the `smb-onboard` skill runs. The answer is stored in the Cowork session memory directory. It sits on the `Output preference` line inside a block headed `## Business context`.

If Dmitri, or someone helping him, wants to see how that block is laid out, its format is defined in `skills/smb-onboard/reference/onboard-checklist.md`. The rule about where the preference lives comes from the plugin's `shared/document-format.md` file.